Tom manages operations for a bicycle accessories brand whose Shopify store has been running for years. Stock sits in two locations, a spring promotion is coming up, and his boss wants to know how the store is performing. He isn't looking to build anything new.

The Shopify plugin for Claude covers established stores as well as new ones. Its Claude marketplace listing says that users who already have a Shopify store can connect it and then do four kinds of work: manage inventory across locations, create discount codes, review orders and customer details, and pull analytics on the store's performance.

Tom's list maps onto these directly. His two stock sites fall under inventory across locations, the promotion calls for a discount code, and his boss's question calls for analytics. Each depends on first connecting the existing store.